**Runbook: a scheduled job that picks up active local sessions (Python)**

Local sessions are conversations with Claude that run on users' machines, such as Claude Code in a terminal. The Compliance API lists them for Claude Enterprise organizations (coverage of some products is in beta), using a Compliance Access Key with the `read:compliance_user_data` scope.

```python
import os
from datetime import timedelta
import requests

URL = "https://api.anthropic.com/v1/compliance/apps/sessions/local"
HEADERS = {
    "x-api-key": os.environ["ANTHROPIC_COMPLIANCE_ACCESS_KEY"],
    "anthropic-version": "2026-10-21",
}

def active_sessions(previous_start):  # timezone-aware datetime
    bound = previous_start - timedelta(minutes=5)  # "a few minutes"
    params = {"updated_at.gte": bound.isoformat(), "limit": 500}
    found = {}
    while True:
        r = requests.get(URL, headers=HEADERS, params=params)
        r.raise_for_status()
        body = r.json()
        for session in body["data"]:
            found[session["id"]] = session
        if body["next_page"] is None:
            return found
        params["page"] = body["next_page"]
```

**Each run**

1. Record the run's start time before the first request.
2. Keep the subtraction. A new call becomes queryable only after a short processing delay. With the bound at exactly the previous run's time, a session whose final call was still indexing falls behind the bound, no later run returns it, and no error reports the loss.
3. Overlapping windows return repeats, so key sessions on `id`. `created_at` is unsuitable as a key because it can shift between runs. Store the ID whole and never parse it: it is opaque, and its format might change without notice.
4. Re-fetch each returned session's transcript from `GET /v1/compliance/apps/sessions/local/{session_id}/messages` and deduplicate messages on their `id`.
5. Write unfamiliar `product_surface` values through unchanged and ignore fields the job does not expect, so a newly shipped product surface does not break the run.

**Periodically**

Run a reconciliation pass over an older window. Retrieving a session or its messages always reflects the latest retained call, which makes this pass more thorough than enlarging the overlap.